Tomasz writes software for a yoga studio whose instructors teach over video from Windows laptops. An instructor asks for a way to see whether her camera feed is going out well and whether the video coming back from students is holding up. In the Zoom Meeting SDK for Windows, `GetVideoConnQuality` answers both questions for the local user, with the argument selecting the direction:

```cpp
// Video the local user is sending
ConnectionQuality sentQuality = meetingService->GetVideoConnQuality(true);

// Video the local user is receiving
ConnectionQuality receivedQuality = meetingService->GetVideoConnQuality(false);
```

Both calls return a `ConnectionQuality` value, an enum that runs from `Conn_Quality_Unknown` to `Conn_Quality_Excellent`. There is a requirement: at least 2 users must be sending/receiving video. An instructor alone before class does not meet it, so Tomasz tests with a second participant. The calls appear in the service quality example of the Zoom plugin in Anthropic's knowledge-work-plugins repository.